A museum's audio-guide team wrote one rule for all notifications from Claude Managed Agents: look up the thing that changed, then update the local record. The rule works until someone removes a resource, and then the lookup fails and the record lingers.

Fetching is right for most webhooks, since their payloads are thin. Deletion events are the exception, because no object is left to fetch. For `session.deleted`, `vault.deleted`, `vault_credential.deleted`, `agent.deleted`, `deployment.deleted`, `environment.deleted` and `memory_store.deleted`, the handler treats the event itself as final and skips the lookup.

With `event` returned by `client.beta.webhooks.unwrap()` in the Python SDK, and two app helpers:

```python
data = event.data
match data.type:
    case "session.deleted":
        remove_local_record(data.session_id)  # nothing to fetch
    case "session.updated":
        save_local_record(client.beta.sessions.retrieve(data.session_id))
```

Order is not guaranteed either: a `.deleted` event can arrive before the `.archived` event for the same resource.